`enforced_spend_limit_reached` is an error code that the Claude API can return when a client creates a Message Batch, a set of Messages API requests submitted together with `POST /v1/messages/batches`. Its HTTP status is 429. Like the other codes specific to this endpoint, it is carried in the response body as the value of `error.details.error_code`.